Fourteen days is the window for spotting interactions that never reached the CRM. If a deal's contact appears in an email thread or calendar event within that period, and the interaction is more recent than HubSpot's `notes_last_updated` field, the deal gets flagged. Claude's proposed fix is to log the missing activity. The deal is left unmarked, since the field refreshes by itself once the activity is logged. This is the last-activity check of the `crm-autopilot` skill in Anthropic's small-business plugin.